A city library is cataloguing scanned pamphlets. Most requests cover three or four items, but now and then a whole donated collection of several hundred arrives, and a fixed set of helpers handles that poorly.

Dynamic workflows in Claude Managed Agents (beta) fit the large batches: a workflow run handles work with many pieces better than a roster of listed helper agents. On an agent whose `multiagent` type is `multiagent_20261001`, workflows are on unless `workflows` is `{"type": "disabled"}`. The recommended setup writes `{"type": "enabled"}` and adds a `system` line saying when to start a run. In Python:

```python
system = "For a whole collection of pamphlets, start a workflow run that catalogues them in parallel."
multiagent = {"type": "multiagent_20261001", "workflows": {"type": "enabled"}}
```

The exception is when workflows are unwanted or the agent's cost must be kept down. With workflows on, give the session a budget. Amazon Bedrock accepts only the `coordinator` type, which can't start workflow runs.